# Reading a Bundle in the beta Claude Tag API

In Claude Tag, a Bundle is an object that can be attached to Slack channels and Slack workspaces and that holds Plugins, GitHub repository access, credentials and domain rules. Reading everything about one takes five requests, because Get Bundle returns the Bundle itself and omits what it grants.

```
GET /v1/organizations/claude_tag/bundles/{bundle_id}
GET /v1/organizations/claude_tag/bundles/{bundle_id}/plugins
GET /v1/organizations/claude_tag/bundles/{bundle_id}/repositories
GET /v1/organizations/claude_tag/bundles/{bundle_id}/credentials
GET /v1/organizations/claude_tag/bundles/{bundle_id}/domains
```

Get Bundle Plugins answers with the identifiers of the Plugins the Bundle holds. A `POST` to that same path replaces them through `plugin_ids`, which stands for the whole list. Null or an empty list empties it, and omitting it changes nothing. Added Plugins must be available to the organization, while one already held can always stay.

The repositories read names, by their current names, the GitHub repositories where the Bundle gives Claude write or read-only access. Two kinds of access are absent from it: access to repositories of a personal account, and access that Claude's GitHub App cannot use now.

Credentials are listed newest first by `created_at`, always without the secret. Fetching a single one at `.../credentials/{credential_id}` hides it too. The secret never comes back in any response, starting with Create Bundle Credential, which also does not try it against the service.

List Bundle Domains shows the hosts that the Bundle allows or blocks, again newest first by `created_at`. These entries come from a `POST` to the domains path and govern requests in sessions that can use the Bundle. In an Anthropic-hosted environment they do not cover Claude's fetch tool, or API requests and Git operations on GitHub.